During harvest, an agricultural co-op's dispatch channel in Slack gets very busy, and Claude's unprompted help dries up just then. A developer suspects an outage.

It can be normal behavior for the `automatic` reply mode of Claude Tag. In that mode Claude reads the channel and replies when it can help, but it can stop reading on its own when a channel is quiet or busy.

The `always_awake` mode differs in one respect: Claude doesn't stop reading the channel on its own. Otherwise it acts as under `automatic`, so it still replies when it can help. Through the Claude Tag API (beta, Claude Enterprise organizations only), the developer stores the mode with Update Slack Channel:

```json
{"settings": {"reply_mode": {"type": "always_awake"}}}
```

This mode, called **Always awake** in claude.ai, might not be available in every channel.